**Why a repository name in a profile update can look wrong**

A repository in the record of an updated Claude Code agent proxy profile (an access-policy bundle) may show an outdated name, or a number in place of owner/name. The labels in `repos_added` and `repos_removed` exist for display, were resolved at recording time, can trail a rename, and fall back to the numeric GitHub ID if no name is available. Enforcement relies on IDs. For reliable matching in the Claude Compliance API feed (`GET /v1/compliance/activities`), use the parallel arrays on `ccr_agent_proxy_profile_updated`, ordered identically and also capped at 100: `repo_ids_added` and `repo_ids_removed`.